Creating a matter does not make it the active one in claude-for-legal's corporate-legal plugin, because Claude is instructed to ask the user whether to switch. By that point the intake is complete and the new matter's folder holds a template-based `matter.md`, a `history.md` containing one "Opened" entry, and a `notes.md` with nothing in it yet. These steps come from the logic for `new <slug>` in the `matter-workspace` skill.